**`Last-Event-ID` reconnection removed by SEP-2575**

`Last-Event-ID` reconnection was the mechanism behind resumable SSE streams in the Model Context Protocol (MCP), and SEP-2575 (Final, created 2025-06-18) removes it. Under this proposal a connection drop implicitly cancels the request. Resuming a stream would also force the server to retain per-request state across connection failures, which contradicts the stateless-by-default paradigm. Workloads needing resumability MUST use the tasks primitive instead. SEP-2575 documents the accepted design only, and the current MCP specification is the authority on present requirements.